**We'll link a new organization to our Verification Portal profile next month, after accepting the EFS terms. Does it escape the Compliance API?**

Don't count on it. Accepting the terms for Enterprise Frontier Safeguards (EFS), in beta on Claude Models on Google Cloud (Anthropic managed), turns on the Compliance API, which starts recording activity. That happens for your organization and for any other eligible organization linked to your Verification Portal (portal.anthropic.com) profile. An organization linked after acceptance can get it too.

The parent relationship works differently. From a Claude Console organization, the Compliance API doesn't spread to its parent organization or to the parent's other organizations. In a Console organization with EFS, you can't turn the API off yourself.